Switching the Compliance API off in Claude Console leaves a trace in the audit trail. Although other activity goes unrecorded while the Compliance API is off, two exceptions are still recorded: Access Transparency events, and the setting change itself. Turning the API back on is logged in the same way. The entry shows the person who made the change and the time, and it appears in the Activity Feed (the Compliance API's log of who did what and when) as `org_compliance_api_settings_updated`.